**Default project notifications in the Claude desktop app**

Desktop notifications for a Claude Code project appear by default in three cases: Claude posts in the project conversation, a thread hits an error, or a thread needs your input. A thread is the session Claude starts for one task in the project. The Claude desktop app shows none of these notifications while you're viewing the project. If you use the project in a browser at claude.ai/code, look instead for the dot on the project's side panel button. Projects are in public beta on Pro, Max, Ultra, Team, and Enterprise plans.